**`tool_result` blocks in the Ruby MCP client's tool loop**

A `tool_result` block reports one tool's outcome back to Claude. In the Ruby Model Context Protocol (MCP) tutorial client, each block includes the `tool_use_id` of the request it answers and an `is_error` flag. The loop repeats at most `MAX_TOOL_TURNS` (10) times; per pass it runs every tool call in Claude's response and puts all of that turn's blocks in one user message.

```ruby
{ type: "tool_result", tool_use_id: tool_use.id, content: result_text, is_error: is_error }

messages << { role: "user", content: tool_results }
```